Priya runs the back office of a small tutoring company and has hired a freelance developer to connect the company's scheduling system to Zoom. He has asked what she already has in place, and she wants to gather everything before his first billable day.

The zoom-general skill answers this. It is the cross-product reference skill in the partner-built Zoom plugin for Claude, found in the GitHub repository anthropics/knowledge-work-plugins. It lists three prerequisites for building a Zoom integration:

1. A Zoom account on the Pro, Business or Enterprise plan.
2. An app created in the Zoom App Marketplace at marketplace.zoom.us.
3. OAuth credentials, meaning a Client ID and a Secret.

Priya should first confirm that her account is on one of those three plans. The app is then created in the Marketplace, and its Client ID and Secret are what the developer copies into the scheduling application.